**I've been burned by worksheets that didn't match the lesson plan. What does Anthropic's k12-lesson-plan-creation skill have Claude verify before handing materials over?**

The skill tells Claude to read the Claude Docs and the artboards (the printed pages on the Design canvas) back, compare them with the content file `lesson.json`, and fix any mismatch. Student pages should set the same tasks as the plan: the same number of tasks, with the same numbers, reading level and level of thinking. Everything a student page uses should be named in the plan's materials list and in the phase that uses it. The exit ticket should read the same everywhere it appears. A figure or number line that the plan talks about must be visible in the Doc or on the Teacher figures page.